**Q: The end customer's admin doesn't want to hand our AWS role their whole bucket. What is the exact permission list we need for EFS on Amazon Bedrock?**

Your role needs S3 access to one prefix and two actions on the key. When the end customer holds the S3 bucket and KMS key for Enterprise Frontier Safeguards (EFS), they grant your platform's AWS role:

- `s3:GetObject` and `s3:PutObject`, limited to `amazon-bedrock-retention-storage-validation/*`
- `kms:GenerateDataKey` and `kms:Decrypt` on the key

The S3 grant should cover only that prefix. The purpose of the access is to let you save the bucket on that end customer's Bedrock project, which is a later step of onboarding.